**Q: I left a shared computer logged in to Claude for Government, so I ended that session from my laptop. That fully locks it, right?**

Not completely. Signing out another session from the **Sessions** tab in the web portal does not touch your agency's single sign-on session, which is the one held with your agency's identity provider. If someone at that computer tries to sign back in, the identity provider may still let them straight through without a password. The order to follow is to sign the session out in Claude for Government first, which you have done, and then contact your agency's identity team to end the single sign-on session.